**Q: XML tags, examples, or step-by-step reasoning: do I have to pick one when prompting Claude?**

They can be combined. According to the Claude documentation used in the Claude Cookbook guide "Retrieval augmented generation" (July 2, 2024), XML tags work together with other prompt engineering techniques. Two pairings were named. Multishot prompting, which means including examples in the prompt, uses `<examples>` tags. Chain of thought, where Claude reasons step by step before answering, uses `<thinking>` and `<answer>` tags. A sample instruction from the same documentation was "Before answering, explain your reasoning step-by-step in `<thinking>` tags". The stated result of combining these techniques was "super-structured, high-performance prompts". This advice dates from July 2024 and was written for the models of that time.